An agent that drafts lesson plans for a tutoring platform was set up with web access switched off. After the developer adjusts its tools mid-conversation, it has web search again and its approval settings have vanished. The update contained the bare entry `{"type": "agent_toolset_20260401"}`.

In Claude Managed Agents, a `tools` array sent through `sessions.update()` replaces the previous one completely. The new array must keep the toolset's `default_config` and `configs`, along with each custom tool's `permission_policy`. Otherwise the permission policy reverts to `always_allow` and the web tools come back on.

The fix, in the Python SDK's beta client and on an `idle` session, is to resend the settings:

```python
client.beta.sessions.update(
    session.id,
    agent={"tools": [{
        "type": "agent_toolset_20260401",
        "default_config": {"permission_policy": {"type": "auto"}},
        "configs": [
            {"name": "web_fetch", "enabled": False},
            {"name": "web_search", "enabled": False},
        ],
    }]},
)
```

Reading the session with `GET` and editing its current array avoids dropping these fields.